**Enable Remote Control for all sessions** is a Claude Code option, reached by running `/config`, that controls whether every interactive session connects automatically to Remote Control, the feature for continuing a local session from claude.ai/code or the Claude mobile app. It accepts three values. With `on`, each interactive session connects as it starts. With `off`, auto-connect is turned off in your user settings. With `default`, your choice is cleared and the applicable default takes over. The VS Code extension has an option of the same name in its command menu's Settings section, and the Desktop app has its own auto-connect setting.